**New to the Zoom Video SDK on iOS. Which files in the `zoom-video-sdk-ios` skill come first?**

Begin with `ios.md`. The `zoom-video-sdk-ios` skill, part of the partner-built Zoom plugin in Anthropic's knowledge-work-plugins repository, gives a numbered "Start Here" reading order of nine files. After `ios.md` come two concept files, `concepts/lifecycle-workflow.md` and `concepts/architecture.md`. Fourth is an example, `examples/session-join-pattern.md`, and fifth is `scenarios/high-level-scenarios.md`.

Three reference files take positions six to eight: `references/ios-reference-map.md`, `references/environment-variables.md` and `references/versioning-and-compatibility.md`. The list ends with `troubleshooting/common-issues.md`, which covers troubleshooting of common issues.